**Q: Why inject custom audio into a Zoom Video SDK session at all?**

The "Send Raw Audio" example for Windows, part of the Zoom plugin in Anthropic's knowledge-work-plugins repository, names four use cases. The first is a virtual microphone that carries custom content. The second is text-to-speech output, where synthesized speech is what participants hear. The third is playback of pre-recorded audio. The fourth is an audio effects or processing pipeline. In each case the application supplies the audio itself, as 16-bit PCM (uncompressed samples) at 32000 Hz, and hands it to the Zoom Video SDK, which delivers it to the session's participants.